**Concurrent installation error in the Claude Desktop installer on Windows**

The concurrent installation error is a Windows-specific problem in which installing Claude Desktop produces a message that another installation is in progress. When no other installation is actually under way, try running the installer as Administrator. That step is meant for the case where the report is mistaken.